Code with Claude and Code with Claude: Extended were given different roles in Anthropic's description of them. Anthropic said that Code with Claude is "where you hear what's new," while Extended is "where you see it in the wild." Extended was the second event, held just for independent developers and early-stage founders, with its London edition dated 20 May 2026.